**How a client's values end up inside an MCP prompt**

A prompt on a Model Context Protocol (MCP) server can contain variables whose values are chosen by the client at request time. The client sends those values along with the prompt's name, for instance as the Python dictionary `{"doc_id": "plan.md"}`. Each entry reaches the server's prompt function as a keyword argument, so `doc_id` arrives with the value `"plan.md"` and is placed into the prompt. Handing over prompt arguments as keyword arguments is how MCP prompts get variable interpolation.